Reasoning done on early turns can disappear from a Claude API conversation if a later turn is sent to a different model. Take a debugging session in which one Claude model has thought through several hypotheses before a router hands the next message to another model. For many model pairs, the first model's thinking is dropped at that handoff. The cause is switching models mid-conversation, and the way to avoid it is to select the model per conversation.